# Design note: what stays on disk after a self-hosted session ends

**Scope.** This note covers Claude Code self-hosted environments, in public beta on Team and Enterprise plans, where runner processes execute cloud sessions on the operator's infrastructure. It matters for any disk that outlives the runner process: a persistent `--base-dir`, or a setup that restarts the runner on the same filesystem, as the Docker Compose recipe does.

**Residue in the clone.** At `--capacity 1`, a runner that keeps its clone resets it between sessions. Untracked files are not removed by that reset, so those left by the locked owner's earlier sessions (the locked owner being the one owner the runner serves) remain in the working tree.

**Residue beside the clone.** For each session, the runner creates entries under `<base-dir>/_sessions/`. Among them are:

- the session's Claude config directory, which holds a local copy of the conversation transcript;
- the session's uploaded files, if it has any;
- the session directory, containing what Claude wrote there and any leftover worktree or `checkout` hook checkout.

By default these stay after the session ends. Two consequences follow on a long-lived disk. The entries pile up, so the volume has to be sized for that growth. And because all sessions run as the runner's own user, any later session served from that disk can read them.

**Mitigation.** Start the runner with this flag to delete each session's per-session directories as the session ends:

```
--remove-session-state
```

**Limits of the mitigation.** Cleanup is best-effort, and a runner killed before its cleanup runs leaves the directories behind. The flag also doesn't touch the canonical clone or files that a session wrote elsewhere on the host, such as in the temporary directory.